A wrong answer about an account's purpose can take Anthropic support to correct, so it helps to know the right one in advance. The question might appear in Anthropic's Verification Portal while a platform is verifying an AWS account or Google Cloud project that it is linking for user profiles. For an account or project that handles requests on behalf of end customers, the option to pick is **Customer use**.